Tomasz maintains a bot that joins his sales team's Zoom calls. It has started misbehaving, and he cannot tell whether the trouble is in sign-in, in the calls to Zoom's servers, or in the meeting audio itself. He needs to know where to look before changing any code.

Locating the fault is the first step of `/debug-zoom`, a workflow in the partner-built Zoom plugin for Claude (repository anthropics/knowledge-work-plugins). Step 1 tells Claude to identify the failing layer, meaning the part of the integration where the failure happens, from six options:

- auth
- API request
- webhook
- SDK init
- media/session behavior
- MCP transport

This step comes before the skill's requests for evidence, its ranked causes and its verification plan. Tomasz's three guesses correspond to auth, API request and media/session behavior on that list.